**Why do I have to opt in with a header at all? Can't the Claude API just let me use memory stores?**

The header is how Claude Platform opens up features that aren't yet in the standard API. Sending a beta header gives a request access to experimental features and new model capabilities ahead of their inclusion in the standard API. Memory stores, which let Claude Managed Agents keep information across sessions, are in beta on every model, so their requests require one. The value is `agent-memory-2026-07-22` on the Claude API, Claude Platform on AWS and Claude Models on Google Cloud (Anthropic managed). Amazon Bedrock uses `managed-agents-2026-04-01` instead. On the first three platforms, sending both values on a memory store call returns a 400 error.